**Prompt caching: the first adaptive thinking request misses**

Prompt caching on the Claude API treats a request's thinking settings as part of the cached prompt. Replacing `budget_tokens` (extended thinking) with `thinking.type` of `"adaptive"` and an `output_config.effort` level alters those settings. As a result, the first request sent after the change misses the cache. This holds even when the model stays the same, for example Claude Opus 4.6 both before and after, and it is normal behavior for the migration.